**Q: Which IAM permissions does a caller of the Amazon Redshift Data API need?**

It needs two kinds, according to the `redshift-api` skill reference in Anthropic's claude-tag-plugins repository. The first is the `redshift-data:` action permissions on the cluster or workgroup ARN, such as `redshift-data:ExecuteStatement`, `:DescribeStatement` and `:GetStatementResult`.

The second is a permission to retrieve credentials, which depends on your setup:

- **Provisioned cluster with `DbUser`:** `redshift:GetClusterCredentials` (or `GetClusterCredentialsWithIAM`) on `dbuser:<region>:<account>:<cluster>/<dbuser>` and `dbname:.../<database>`.
- **Serverless:** `redshift-serverless:GetCredentials` on the workgroup ARN.
- **Secrets Manager:** `secretsmanager:GetSecretValue` on the secret ARN.

`DbUser` is the connection field for temporary credentials, and it works only with provisioned clusters.